**We run both oncology and neurology studies. Does the clinical-trial-protocol skill suggest which rating scales or imaging criteria to use?**

It gives examples, to be chosen as appropriate for the indication. The clinical-trial-protocol skill in Anthropic's anthropics/healthcare repository lists common validated instruments in five groups. For quality of life it names EQ-5D-5L, EORTC QLQ-C30 and SF-36. Functional assessments include Karnofsky, ECOG and the Barthel Index. The cognitive assessments are MMSE and MoCA. Symptom scales are described only as disease-specific, with none named. Under imaging criteria, it pairs RECIST v1.1 with solid tumors and Lugano with lymphoma. The list appears in the skill's instructions for Section 8.1 (Efficacy Assessments) of a protocol.